An unset `Thinking` field in the Anthropic Go SDK's `MessageNewParams` means different things across Opus versions in the Claude API. On Claude Opus 5, thinking is on by default, so the request runs adaptive thinking, where Claude decides when and how much to reason. The result equals sending the adaptive union, `anthropic.ThinkingConfigParamUnion` with `OfAdaptive` set. On Opus 4.8 and Opus 4.7, the same unset field means no thinking.